**I've added the MCP SDK crate to my Rust project, but the tutorial code clearly pulls in more. What else belongs in my dependency list?**

Apart from `rmcp`, the Rust Model Context Protocol (MCP) SDK, the client tutorial for docs version 2026-07-28 uses seven more crates. Add them under `[dependencies]` in `Cargo.toml`:

```toml
anyhow = "1.0.104"
jsonschema = "0.59"
reqwest = { version = "0.13", features = ["json"] }
serde = { version = "1.0", features = ["derive"] }
serde_json = "1.0.151"
tokio = { version = "1.53", features = ["full"] }
dotenvy = "0.15.7"
```

Three of them need a feature flag: `json` for `reqwest`, `derive` for `serde`, and `full` for `tokio`. The client uses `reqwest` to call Anthropic's Messages API directly and `jsonschema` to check structured tool results against the schema a tool declares.